**Two customers, two paths to an EFS workspace**

Customer A's requests run through a Claude Platform workspace that isn't linked to them. Customer B already has a workspace linked to their user profile. Both now want to hold their own bucket under Enterprise Frontier Safeguards (EFS). For A, the platform makes a new workspace and shifts the existing traffic into it. B is handled differently, through the separate procedure called Workspaces already linked to a customer.